**Commentary between tool calls: when to test removing it**

Commentary between tool calls is the text that a Claude API agent writes as it moves from one tool call to the next. It consists of output tokens, so it adds to the time to finish. Where nobody reads this text, an instruction not to write it is a candidate latency change, to be tested before adoption. The test matters because quality can fall: commentary can help keep the model on track during long tasks. Some Claude models write progress updates and return these notes as thinking blocks, so check the target model's behavior first.